**Browser sign-in to an MCP server for Claude Desktop 3P users**

Each Claude Desktop 3P user can sign in to an MCP server through the browser, provided that the server supports OAuth. An administrator enables this in the Enterprise Admin Console by choosing one of two options, **Bring your own client** or **Auto-register (dynamic client registration)**. Both are values of the **OAuth** setting, found on the console's **Connectors** page.